`cma-values.yaml`, the settings file for the `cma-sandboxes` chart that runs Claude Managed Agents sandboxes on Kubernetes, needs three choices from you. `platform` is `gke` (GKE with the Agent Sandbox add-on), `eks`, or `generic` (any other cluster with the upstream controller). `egress.cmaServer` locates the Claude Managed Agents server. `egress.clusterCIDRs` lists the cluster's API endpoint and any range of yours outside the private ranges, keeping sandboxes off them; `egress.clusterIsPrivate: true` is the alternative.

```yaml
platform: gke
egress:
  clusterCIDRs:
    - 203.0.113.10/32        # the cluster's API endpoint
  cmaServer:
    public: true
```